A consultant is writing handover notes for a client whose Slack channels use Claude Tag and are managed as code. He wants to list everything that can appear beneath a channel's reply mode source entry, and he suspects that two of the entries are empty.

The client uses the Anthropic Terraform provider (public beta), where `anthropic_beta_claude_tag_slack_channel` represents a Slack channel set up for Claude Tag. On that resource, `sources.reply_mode` contains six nested attributes:

- `default`
- `slack_channel`
- `slack_default`
- `slack_grid_channel`
- `slack_parent_channel`
- `slack_workspace`

All six are read-only, so they are values to read and have no place among the arguments he configures. His suspicion is right: the nested schemas for `sources.reply_mode.default` and `sources.reply_mode.slack_default` list no fields. The other four carry identifiers. `slack_channel` and `slack_parent_channel` have `slack_channel_id`, `slack_workspace` has `slack_workspace_id`, and `slack_grid_channel` has a nested `slack` attribute.